`user.message` and `user.define_outcome` are the two event types that a reconnecting Claude Managed Agents client (beta, C# SDK) looks for after the newest status event in the session history. If that status event is an idle whose reason isn't `requires_action`, and neither event type follows it, the client stops without reading the new stream. It also stops when the session is `terminated`. In both situations the stream would send nothing that ends the read loop.